The CFO of a small firm is undecided about AI tools and assumes adopting them means assembling a complicated set of software. Alice Fong of Anthropic's corporate finance and strategy team offered different advice in May 2026. Start simple by asking Claude to read a document and summarize it, then keep pushing the boundaries. She finds Claude most valuable on recurring workflows such as board cycles and monthly reviews, where consistency compounds and project memory gets richer with every pass. No elaborate stack is needed, she says; she runs almost entirely on Claude Cowork projects, Claude for Excel and the Google Suite Connector. For anyone unsure which Claude surface to use, her suggestion is to ask Claude.